**Stopping developers from extending allowlists in Claude Code**

Deploying an `allowedMcpServers` list or `permissions.allow` rules through Claude Code managed settings doesn't close those lists, and developers can still append entries of their own. Where a list has a lock, the administrator should deploy it alongside the list. For permission rules the lock comes with an extra task: any ask and deny rules the organization depends on need to live in managed settings as well. That lock is `allowManagedPermissionRulesOnly`, one of the keys following the `allowManaged*Only` naming pattern.